**Code review: plugin access script (Python SDK, Claude Enterprise Plugins API)**

The script lists the shares on a member-owned plugin and removes a group's installation setting from an organization-owned one.

```python
client = anthropic.Anthropic()

shares = client.organization.plugins.shares.list("plugin_01Mr2wP7sU3aJ8vX5cY6nS9t")
for share in shares:
    print(f"plugin_id: {share.plugin_id}")

removed_setting = client.organization.plugins.installation_settings.remove(
    "rbac_group_01F3xQqQzXyWvUtSrQpOnMlK",
    plugin_id="plugin_01Hq3vX8kZcN2mB7pR4tY9wL",
)
print(f"plugin_id: {removed_setting.plugin_id}")
```

**Pagination is correct.** Iterating over `shares` fetches additional pages automatically. If this is ever rewritten against raw HTTP, the code must check `next_page`: an empty page means the list is complete only when that field is `null`.

**Handle both empty and `404`.** No output from the loop means the owner has not shared the plugin. Passing an organization-owned plugin to `shares.list` returns `404`, so callers should know the ownership first.

**The share output says too little.** Every line prints the same plugin ID. A share object has `type` `plugin_share`, `plugin_id`, `target`, and `granted_at`, and the last two are the informative ones. A target looks like `{"type": "organization_member", "user_id": "user_01WCz9BvGLdMYRUMmcAxMWvW"}`. Avoid titling `granted_at` "first shared", because an owner's later change in claude.ai replaces it with the time of that change.

**The `remove` arguments are in the right places.** The two calls differ: `shares.list` takes the plugin ID positionally, whereas `remove` takes the target positionally and the plugin as `plugin_id=`.

**Log the full key of the removal.** The `plugin_installation_setting_deleted` response offers no `id`, so record `plugin_id` together with `target`. The target is `{"type": "rbac_group", "rbac_group_id": "rbac_group_01F3xQqQzXyWvUtSrQpOnMlK"}` here and `{"type": "organization"}` for an organization-wide removal.